**Finding out why people say it "didn't work"**

The help desk lead at a manufacturing company keeps hearing vague complaints from the planning team that Claude "got stuck" or "needed three tries". Few people file tickets, so he can't tell which problem to fix first.

The Most common pain points section of a smart report sorts this out. Smart reports are a Claude Enterprise feature, off by default, that analyzes how a team uses Claude. This section shows what got in the way, by category. Examples include a connector that wasn't set up, output that didn't match the ask, approval or sign-in gating, tool failures, and rework loops. Clicking into a category shows more information. If a missing connector turns out to be a common category for the planning team, he can click into it and start his fixes there.